What does a single hardcoded tool call lack once real calendar work begins? It offers Claude only one tool, it answers only one request for a tool, and it has no plan for a tool that fails, such as a calendar that refuses an oversized guest list. Closing those gaps takes three capabilities: support for several tools, support for parallel tool calls, and error handling. An agent on the Claude API with all three is what the "Build a tool-using agent" tutorial from Anthropic calls production-shaped.